**Do we need a Claude seat for everyone in Slack before they can use Claude Tag? We have far more Slack users than seats.**

No, not for channel use. Slack users can work with Claude in channels without holding a Claude seat, because the work Claude Tag does in Slack channels and group DMs bills to your organization's usage balance rather than to individual seats.

You control that cost with the spend limit, a cap your organization sets on how much of the usage balance Claude Tag can use each month. One-to-one DMs follow different rules: a DM from a member who has connected a Claude account bills to that member's own seat.